**Can a forced refresh get past a held connection?**

No. Take a Linked billing customer whose stored tokens were put on hold, meaning the refresh token might already have been used, while the access token still has more than 600 seconds to live. Anthropic's Python sample for the Claude Platform OAuth beta raises `RefreshOnHoldError` here whether or not you force it. Right after reading the store, and still inside the per-connection lock, it looks at the hold; the expiry margin, request building, saving the held copy, the POST and the final save all come later in `refresh_connection()`.

```python
# Both raise RefreshOnHoldError when the stored tokens have on_hold=True
refresh_connection(connection_id)
refresh_connection(connection_id, force=True)
```